**What headers do I need to hit Managed Agents from plain curl?**

Raw HTTP requests to the Claude Managed Agents API carry four headers: the content type, your API key, the API version, and the beta flag `managed-agents-2026-04-01`. A bash array keeps them reusable when you work without an SDK:

```bash
export ANTHROPIC_API_KEY="your-api-key"

HEADERS=(
  -H "Content-Type: application/json"
  -H "x-api-key: $ANTHROPIC_API_KEY"
  -H "anthropic-version: 2026-10-21"
  -H "anthropic-beta: managed-agents-2026-04-01"
)
```

Expand the array with `"${HEADERS[@]}"` in each curl call, for instance on `POST https://api.anthropic.com/v1/agents`. Two dates are involved, and they are easy to swap by accident: `2026-10-21` belongs to `anthropic-version`, while `2026-04-01` is part of the `anthropic-beta` value.